A marketing specialist, Joelle, copied a skill from a former colleague's folder and uploaded it. The app wouldn't let her use it. When she read the files, she found an old password written into one of the scripts.

Her organization runs skill scanning in Claude Desktop on third-party (3P), which looks for signs such as hidden code execution, credential exposure, or data exfiltration. Her upload got the **Blocked** result. **Blocked** means that the version the user saved failed the scan, and the user can't use that version.

Joelle can fix this herself. She corrects the skill, in this case by removing the password, and uploads it again, which starts a new scan. The same route applies to a blocked plugin. She can use the corrected version if the new scan ends in **Pass** or **Caution**.